**Chronicle: the two weeks after Claude Opus 5 arrived**

**July 24, 2026.** Claude Opus 5 became available in five places at once. Developers could call it through the Claude API, Claude Platform on AWS, Claude in Amazon Bedrock, Claude in Microsoft Foundry, and Claude Models on Google Cloud (Google managed).

**August 1.** Dreams, still a research preview, began supporting Claude Opus 5.

**August 3.** Claude Enterprise organizations gained a beta way to read cloud sessions through the Compliance API, meaning Cowork sessions started on claude.ai web or mobile. `GET /v1/compliance/apps/sessions/remote` listed them, and `GET /v1/compliance/apps/sessions/remote/{session_id}/messages` returned a single transcript. No new credential was involved: the existing Compliance Access Key worked with the `read:compliance_user_data` scope.

**August 5.** Inference hooks opened in beta, also for Claude Enterprise organizations. An organization pointed Claude at its AI security server, and that server allowed or denied each governed prompt from claude.ai, Cowork and Claude Code before inference went ahead. The requests were signed, the organization could configure how failures were handled, and each denial was written to the compliance Activity Feed.

**August 7.** Claude Managed Agents received two options that concern the models behind a session. The first was the advisor, a model that the session's primary thread could consult in the middle of a turn for strategic guidance. It was declared as a `{"type": "advisor"}` entry in the agent's multiagent roster, naming the `model` to consult, and it had to be at least as capable as the agent's own model. The second was `inference_geo`, which controlled where model inference ran. Developers set it inside the `model` object when creating the agent and could override it for one session.